**Q: Will moving off a `3.0.0-alpha` MCP tunnel release force our members onto new connector URLs?**

No. In Claude Enterprise, a tunnel upgraded from a `3.0.0-alpha` release of the chart keeps its ID, its domain, and its connectors. That differs from a tunnel marked "This is a beta tunnel", which has to be replaced and gets a new domain.

Two cautions apply. Alpha releases use different values and image names, so contact your Anthropic account team for the upgrade steps, and do so before you create a token or start the upgrade. The upgrade can also cut long calls, so account for that when you choose when to run it.